**A text diff of two consecutive requests lights up everywhere. How do I tell noise from real edits to replayed-thinking history?**

Normalize before you diff. The Claude API's preserved-thinking prefix check, which verifies that the conversation before a replayed `thinking` block is unchanged, lets three serialization differences through: JSON key order, `1` versus `1.0`, and string content versus a single text block with the same text. These two messages count as the same:

```json
{"role": "user", "content": "Plan the release"}
```

```json
{"content": [{"type": "text", "text": "Plan the release"}], "role": "user"}
```

Sort keys, compare numbers by value, and collapse a lone text block to its string. The equivalence is for one block holding identical text, so investigate whatever still differs afterward.